**Adaptive thinking gives a 400 on Claude Haiku 4.5. How do I get it to think?**

*I'd heard adaptive replaced the old budget approach everywhere.*

It did not on these older models. Claude Haiku 4.5 and Claude Opus 4.5 both return a 400 error when a Messages API request sets `thinking.type` to `"adaptive"`. Their only route to thinking is `"enabled"`, which selects extended thinking: Claude thinks against a token budget that you supply in the required `budget_tokens` field of the `thinking` object.

Without a `thinking` field, Claude Haiku 4.5 and Claude Opus 4.5 do not think. You can also state that explicitly with `{"type": "disabled"}`, which both accept. If your code serves several models, keep a separate branch for these two.